Can a team keep its current Anthropic organization and simply switch it over to Google Cloud access? No conversion exists, and that holds for organizations that call the Claude API directly too. The team sets up a second, independent organization first. Traffic may then run through both at once while workloads move a few at a time, and the original organization stays on its current billing. That second organization is the one for Claude Models on Google Cloud (Anthropic managed).